Since enabling the test login for the browser console, a developer of a farmers'-market stall allocator needs to know where server settings now go. His self-hosted Claude Managed Agents Compose stack runs with the mock sign-in provider, the release's stand-in for single sign-on. In that mode, the file to edit is `compose.config.oidc.yaml`, and `compose.config.yaml` is the wrong place.

After saving the change, he restarts the server container from the terminal used for `docker compose`:

```bash
docker compose restart cma-server
```

If that terminal is a newly opened one, he first repeats the line that selects the mock-provider stack, because it holds only in the terminal where it was run:

```bash
export COMPOSE_FILE=docker-compose.yml:docker-compose.oidc.yml
```

While the mock provider is on, he sticks to throwaway data, since it gives an administrator's token to anyone who reaches it.